**Are pypdf, pdfplumber, reportlab and pypdfium2 all MIT? I'm going through the Python libraries used in Anthropic's PDF skill.**

Only one of the four is. According to the license list in the PDF skill's advanced reference (`skills/pdf/REFERENCE.md` in the anthropics/skills repository), pdfplumber is under the MIT License. The list puts pypdf and reportlab under the BSD License. pypdfium2, the Python binding for PDFium (Chromium's PDF library), is listed under the Apache/BSD License. That makes two BSD entries (pypdf and reportlab), one MIT entry (pdfplumber) and one Apache/BSD entry (pypdfium2) among those four Python libraries.